A stateless core, a versioned framework for extensions, and hardened authorization arrived together in one revision of the Model Context Protocol, commonly shortened to MCP. That revision was the protocol's fifth spec release. Anthropic reported it in the Claude changelog entry dated July 28, 2026, which said the new specification was now live.